Application Default Credentials (ADC) supply the Google access token that the SDK client uses for Claude Models on Google Cloud (Anthropic managed). For local development, sign in to ADC with the first command below, and confirm that ADC works with the second:

```bash
gcloud auth application-default login
gcloud auth application-default print-access-token
```

Signing in to ADC is the third access step, after setting the gcloud project and granting `roles/claude.user`.